A discovery team has settled on a protein to pursue, and Noor has been asked to report by Friday which molecules are already known to hit it and how hard.

This is target-based drug discovery, the work of identifying validated compounds for a therapeutic target of interest, and the ChEMBL connector in Claude supports it. With the connector to EMBL-EBI's ChEMBL database switched on, Noor describes the target and any potency cutoff in plain language. Prompts of this kind include:

- "Find all approved kinase inhibitors that target EGFR with IC50 less than 100 nM"
- "What compounds have been tested against the BCL2 protein? Show me the most potent ones with their bioactivity data"
- "Search for GPCR agonists targeting the adenosine A2A receptor and show their mechanism of action"

IC50 is a potency measurement; she substitutes her own protein and threshold.